`max_jwt_lifetime_seconds`, the accepted token lifetime on an Anthropic federation issuer, carries a security cost when raised: a leaked Microsoft Entra token stays exchangeable for a Claude API access token for longer. This matters for Azure managed identity workloads, which need the value `86400`. If a token leaks, disable the federation rule. A tight match on `oid`, the claim holding the managed identity's object ID, limits which identities can exchange a token in the first place.